A user who supplies a Mastodon conversation and wants a respectful, useful draft reply can turn to a skill in Automations.app's Claude marketplace plugin, Mastodon Posts Skills - Automations.app. The listing says the replies keep the conversation's context, leave out unsolicited promotion and protect participant privacy. The skill that does this is named mastodon-community-reply-drafts.